`ConversionError` is raised in the Anthropic SDK for Ruby by a typed reader whose value didn't fit the model. Its message points at `Model[:field]` for the raw value, and `cause` carries the underlying error. `ConfigurationError` covers the credentials and config layer. Where a family of failures deserves its own type, a subclass sits next to its feature, as with `Credentials::WorkloadIdentityError`, `APIResponse::ConsumedBodyError` and the session accumulator's `AccumulationError`.